To come away with a concrete lesson plan for teaching the Description-Discernment loop, an instructor taking Claude Academy's Teaching AI Fluency course picks up the AI conversation from Exercise 2. The AI partner is told that the lesson now being designed focuses on Description-Discernment and rests on the scenario already used. This activity, with an estimated time of 10 minutes, is named "Creating Your Loop Scenario".